To save time, a developer at a furniture retailer built a low-cost helper by pasting in the lead agent's three-page instructions and its entire tool list. The helper's only job is to pull dimensions out of supplier spec files.

A worker listed in a coordinator's roster (its delegation list) in Claude Managed Agents (beta) should be narrow: a focused `system` prompt and only the tools that the job requires. It runs on its own `system` and `tools`, so nothing has to match the lead's. Here the toolset is disabled by default, and three file-reading tools are enabled by name, using the Python SDK:

```python
worker = client.beta.agents.create(
    name="Spec reader",
    description="Read-only. Give it one product; it reports dimensions from spec files.",
    model="claude-haiku-5-5",
    system="Report the dimensions of the product you are given, with a file path for each.",
    tools=[{
        "type": "agent_toolset_20260401",
        "default_config": {"enabled": False, "permission_policy": {"type": "auto"}},
        "configs": [{"name": n, "enabled": True} for n in ("read", "glob", "grep")],
    }],
)
```